**Exercises: reasoning about Compliance API chat messages**

All three problems concern `GET /v1/compliance/apps/chats/{chat_id}/messages`, the Get chat messages endpoint that Claude Enterprise organizations call with a Compliance Access Key scoped to `read:compliance_user_data`.

**Problem 1.** A script calls the endpoint with no query parameters. How many requests does it need in order to see the whole conversation?

*Solution.* One request is enough. With `limit` left out, the full set of messages arrives in a single response. Paging is an option for very long chats: send `limit`, `after_id` or `before_id`, and read `has_more`, `first_id` and `last_id` from the reply.

**Problem 2.** A user message has `created_at` of `2026-04-10T08:09:10Z`, and the assistant message after it has `2026-04-10T08:09:11Z`. A colleague says that Claude began answering at 08:09:11. Is that reading correct?

*Solution.* It is not. The field marks a different event for each role. The user sent the message at 08:09:10, and Claude finished generating its reply at 08:09:11.

**Problem 3.** You are given these IDs from one chat. Can their prefixes tell you which array lists each one?

```
claude_file_01UaT9wBcDfGhJkLmNpQrSv7      dashboard_mockup_v1.pdf
claude_gen_file_01TbR8wAcCeFhJkLnPqStUvX  requirements_summary.csv
claude_file_01Qm7RzKdTgWnYbVx3HcLpE5      requirements_tracker.xlsx
```

*Solution.* They cannot. In this chat the PDF is in the user message's `files`, while the CSV and the XLSX are both in the assistant message's `generated_files`. Two IDs that share the `claude_file_` prefix therefore live in different arrays, and one array mixes two prefixes. A download routine that branched on the prefix would treat the PDF and the XLSX alike, although each belongs to the content endpoint of its own array.